`convert_pdf_to_images.py` is a script in the pdf skill of the research-agent demo, found in the repository anthropics/claude-agent-sdk-demos. It converts a PDF to PNG images, creating one image for each page:

```
python scripts/convert_pdf_to_images.py <file.pdf> <output_directory>
```

The skill's FORMS.md calls for it in both of its form-filling workflows. With fillable fields, Claude analyzes the images to determine each field's purpose. With non-fillable forms, Claude examines them to identify fields and determine bounding boxes.